**Trusting the folder to load network-share links on Windows**

A Windows team that keeps shared Claude Code configuration on a network share may link to it from the project. What decides when those links load is folder trust. Claude Code 2.1.354, dated December 21, 2026, set this behavior on Windows: after the folder has been trusted, the project's agents, its commands and its `.mcp.json` files that point to the network share are loaded.